**Can I keep my custom sandbox image when I enable file copying?**

*We run self-hosted Claude Managed Agents on Kubernetes with a sandbox image we built a few releases ago. I assume file copying only adds a container, so our image can stay as it is?*

That assumption will break your sessions. Rebuild first: all sandbox images, the custom ones included, must be built with the scripts and the `ant` version that ship in the archive of your release. `ant` is the command-line tool.

If copying is switched on while an earlier image is in use, new sandbox pods can't run any session at all. Finish the rebuilds before you enable copying, which belongs to the Files API preview on self-hosted servers.